**Q: Plugin version history via API: which endpoint, what order, how many per page?**

For a Claude Enterprise organization, call the Plugins API endpoint `GET /v1/organizations/plugins/{plugin_id}/versions` with an Enterprise Admin API key that has the `read:plugins` scope. Results are sorted by `created_at` descending, meaning newest first. Because of that order, the first item is the version that the plugin's `latest_version_id` field points to. The `limit` parameter accepts values from 1 to 1,000.

Don't read the first item as the version members are using. That version is identified by the plugin's `served_version_id`, and it can be older. This happens, for example, when the plugin is pinned to a chosen version and a newer upload has been stored without being served.